During a live pub-quiz night, the host's app generates follow-up hints while teams wait, so its developer cares about how quickly replies arrive. He is moving the app's Messages API calls to Claude Fable 5.2 and is going through platform options to see which ones he can count on.

Fast mode is the one on offer. Claude Fable 5.2 and Claude Mythos 5.2 both support fast mode in Messages API requests. Its platform availability is listed separately for each model, so he should confirm that it covers the model and platform he deploys on.

Priority Tier has to come off his list, because neither model is supported on it.

The fast mode support is stated for Messages API requests. An agent on Claude Managed Agents that moves to either model should have `speed: "fast"` removed from its `model` object if it is set there.